**Checking the current stage of an official MCP extension**

The reference for whether an official Model Context Protocol (MCP) extension is Experimental, Beta or Stable is the set of tables on the MCP Extensions Overview page, because repositories older than the extension lifecycle are still adopting the stage-based layout. In that layout, the location of the specification signals the stage: `specification/experimental/`, `specification/beta/` or `specification/stable/`. Once an extension has ended or been promoted into the core specification, it moves to `specification/archived/`.